A PHP batch worker for an invoicing service receives its Claude credential in a variable from the job runner that launches it. The worker has to use exactly that credential when it starts Claude Managed Agents (beta) runs, whatever happens to be configured on the machine.

The Anthropic PHP SDK accepts an explicit key through the named `apiKey` argument of the client constructor:

```php
use Anthropic\Client;

$client = new Client(apiKey: 'your-api-key');
```

In the worker, the variable from the job runner takes the place of the placeholder string. This form is meant only for cases like this one, where a specific key must be injected.

Elsewhere, and particularly in local development, plain `new Client()` is preferred. It resolves credentials from `ANTHROPIC_API_KEY`, `ANTHROPIC_AUTH_TOKEN` or an `ant auth login` profile, so no key is hardcoded.